**Q: Which settings determine the MCP servers people can use in Claude Desktop on 3P?**

Five managed-configuration keys in the Connectors category of Claude Desktop on 3P (third-party deployments) govern MCP (Model Context Protocol) servers:

- `managedMcpServers` is "Managed MCP servers" in the app.
- `isLocalDevMcpEnabled` is "Allow local MCP servers".
- `allowedPluginMcpServers` is "Allowed plugin MCP servers".
- `deniedPluginMcpServers` is "Blocked plugin MCP servers".
- `strictPluginOnlyCustomization` is "Block MCP servers from users' and repositories' Claude Code files".

The last identifier is easy to miss because it doesn't contain "MCP". Each of the five keys also works with the Admin Console.